**Two approaches in single-cell-rna-qc**

The single-cell-rna-qc skill in Anthropic's Bio-Research plugin (repository anthropics/knowledge-work-plugins) describes two ways to do quality control (QC) on single-cell RNA-seq data. Approach 1 is a complete QC pipeline in `scripts/qc_analysis.py`. Approach 2 consists of modular building blocks imported from `scripts/qc_core.py` and `scripts/qc_plotting.py`. Claude is instructed to use Approach 1 by default, unless the user has specific custom requirements or explicitly requests non-standard filtering logic.